**I'm new to remote work. Claude Desktop says `Couldn’t set up Claude Code on <host>` and tells me to ask the machine's administrator. What should I check, and what do I send them?**

Look at the message for a code in square brackets. Two codes have dedicated steps: `[CLI_UNRESPONSIVE]` and `[LINE_NOT_RUN]`. When your message has neither, check the remote machine requirements for SSH sessions in Claude Desktop.

Contact the administrator if the setup failure appears again, or if the message only says to try again or to ask the administrator, as yours does. Send two things: the full message, including any code, and Desktop's logs. It helps to tell them that the SSH login worked and that Desktop couldn't copy Claude Code to `~/.claude/remote/` or start it there.